Scores for a subtitle-translation service ticked up slightly when its developer turned reasoning up a notch, and the plan is to keep turning it up. Before crediting that step, the developer should confirm that the effort dial is alive. In a Claude model × effort cost walk, each row is one model and each step right is a higher effort level; each position is a cell.

The test is realized thinking tokens. Compare them per case between the lower-effort cell and the higher-effort cell. If they changed, the step did something. If they did not change, the dial is dead for that model family, and the small score gain is not evidence of an effect. Cells further right are the same cell at a higher price, so the developer should treat the row as exhausted and stop paying for probes along it.